**Planning an upgrade from Claude Fable 5.1 to Fable 5.2 on Amazon Bedrock's Messages API. Will our between-tool-call status notes carry over?**

Not on that platform. Those notes are progress updates, shown with `thinking.display` set to `"updates"` and the beta `thinking-display-updates-2026-08-18`. Amazon Bedrock's Messages API has them in beta on five models: Claude Fable 5.1, Claude Mythos 5.1, Claude Fable 5, Claude Opus 5.5 and Claude Sonnet 5.5.

Claude Fable 5.2 is absent from that list, along with Mythos 5.2, Opus 5.6 and Sonnet 5.6. All four are listed on Amazon Bedrock (bedrock-runtime), where the beta goes in the request body's `anthropic_beta` array. To keep progress updates on Bedrock, stay on Fable 5.1 or run Fable 5.2 through bedrock-runtime.